Hiro, a graduate student, has an agent building up data-cleaning scripts over a long session. He asks what happens to those files if the container the agent works in stops and a new one starts for the same session.

In the Modal demo from anthropics/claude-quickstarts, the files remain. The demo runs each managed-agent session in a Modal Sandbox and mounts a `modal.Volume` at `/workspace`. The Volume is per session, so it belongs to that one session and outlasts an individual Sandbox. The agent's working tree and any downloaded skills live under `/workspace`, and they survive across sandbox restarts for the same session. A different session gets its own Volume, so Hiro's persistence applies within one session only.